**Q: Once I push the AWS sign-in config out to staff, what do they have to do? And who decides how long they stay logged in to Claude Desktop?**

On a device that receives your deployed Claude Desktop on 3P configuration for Claude Platform on AWS with AWS sign-in, the person clicks **Sign in with AWS** the first time they open the app. They sign in as themselves through your organization's IAM Identity Center and need no AWS tools on the device. How long the sign-in lasts is decided in IAM Identity Center, by the setting named **AWS access portal session duration**. Adjust that value if you want people to remain signed in for a longer or shorter time.